Tuan, a photographer, is selling an old camera body and trying to buy a lens at the same time. After a day on location he wants to know which messages are waiting, send a reply to one seller, and push back on a low bid for his camera.

The chat-and-offers skill in the Eno.vn plugin for Claude Code is meant for this. It reads and answers a person's conversations with buyers and sellers on eno.vn, a marketplace in Vietnam, so it covers both sides of Tuan's trading. It also makes, counters or declines offers in VND, the Vietnamese dong. Its stated uses include someone asking what is waiting in their chats or wanting a reply sent. Tuan can ask in Claude Code what is waiting, then ask to counter the camera offer or decline it.